**How to let a reporting job read usage and cost on Claude Platform on AWS with an API key**

A nightly job that pulls usage and cost figures from Claude Platform on AWS calls the Usage and Cost Analytics API. If it authenticates with an API key, its IAM principal needs three actions in the `aws-external-anthropic` namespace.

1. Grant `ListAccountUsage`, which authorizes `GET /v1/organizations/analytics/usage`.
2. Grant `ListAccountCost`, which authorizes `GET /v1/organizations/analytics/cost`.
3. Grant `CallWithBearerToken`, which permits authenticating with an API key (a bearer token) in place of AWS SigV4.
4. Set `Resource` to `"*"`. Both analytics actions are account-scoped, and a workspace ARN on them has no effect.

```json
{
  "Effect": "Allow",
  "Action": [
    "aws-external-anthropic:ListAccountUsage",
    "aws-external-anthropic:ListAccountCost",
    "aws-external-anthropic:CallWithBearerToken"
  ],
  "Resource": "*"
}
```

`CallWithBearerToken` works at the authentication layer and corresponds to no route. It always accompanies the route-mapped actions that the key holder should perform, which here are the two analytics actions.

Nothing extra goes in the policy for beta requests. Every IAM action on Claude Platform on AWS also authorizes requests that carry the `anthropic-beta` header, so a beta variant of a route uses the same action as the route.

For logging, CloudTrail sorts each action into one of two classes: Data events, for high-volume data-plane operations, and Management events, for control-plane operations. Usage and cost actions count as Data events. They share that class with inference, batch, model, file, skill and user profile actions, and with the Claude Managed Agents actions other than vault and webhook actions.